Claude Duet, Anthropic's proactive agent for work, was set to be shown in action at a live webinar. In the December 10, 2026 announcement that took the product out of research preview, Anthropic scheduled the session for Thursday, December 17 at 11 AM PT. The team that built Claude Duet was to take part, and readers were invited to register.